**How to complete the end-to-end 4D workflow exercise**

"End-to-end 4D workflow" is an exercise in Claude Academy's AI Fluency for K-12 Educators course. It joins the four Ds (Delegation, Description, Discernment, and Diligence), which you practiced one at a time earlier, on a real task. You finish with a completed, usable output that you own and a record of how you got there.

**Part I: Choose your task.** Select something substantive from your own work, due within the next week or two, where AI might genuinely help. In your notes, write what "done" looks like, which parts AI can help with, and which stay yours. Before starting, confirm that you have stripped any student, staff, or personnel data and picked an appropriate tool.

**Part II: Run the full workflow.** Work through the task with AI and answer these questions as you go:

- What did you ask AI to do, how did you frame it, and did you revise the prompt?
- What did the output get right, and what was wrong, thin, or missing?
- What did you keep, change, or throw out, and why?
- What did you add that only you could provide?
- Would you put your name on the final output, and do you need to be transparent with anyone about how it was produced?

**Part III: Debrief.** Once the output is complete, reflect in your notes on how each of the four competencies played out and where you looped back or changed course. Then identify the Part II question that you wrote the most about and the one that felt hardest. Use those two answers to see where your instincts are strongest and where you have room to grow.